Rafael runs long refactors with permission prompts bypassed, and he has added a reminder to each prompt asking Claude never to edit files outside the repository. He wants something enforced instead.

Claude Code v2.1.314 or later has a setting for it:

```json
{
  "permissions": {
    "blockWritesOutsideWorkingDirectories": true
  }
}
```

With `permissions.blockWritesOutsideWorkingDirectories` on, the `Write`, `Edit`, and `NotebookEdit` tools refuse any path outside his working directories. This holds in every permission mode, `bypassPermissions` included, with an exception for some of Claude Code's own files, such as plan files.

The key covers those three tools and leaves other routes open. It places no limit on shell commands, MCP tools, or the programs that hooks run. To restrict where shell commands can write, Rafael also has to turn on sandboxing.